A warehouse assistant already has custom tools for checking stock, and its dispatcher function must now also handle clicks on a label printing program. The developer needs a reliable way to recognize which requests are desktop actions.

With the computer use tool's `computer_toolset_20260801` toolset on Claude Platform, each call is a `tool_use` block. Its `name` is the member tool (one of the toolset's individual actions), and it carries `"toolset_name": "computer"`:

```json
{
  "type": "tool_use",
  "id": "toolu_01WkoTUvSHDzTBu2xnGk8Ep8",
  "name": "left_click",
  "toolset_name": "computer",
  "input": { "coordinate": [512, 742] }
}
```

The dispatcher can route on `toolset_name` and then pick the action from `name`. It also has to loop, since one turn often holds several such calls, which is called a batch action. A `claude-opus-5-6` response might contain a `left_click` followed by a `screenshot`. The application runs them in order and returns one `tool_result` block per `tool_use` block.